`events.stream` and `events.list`, both under `client.beta.sessions` in the TypeScript SDK, are the two ways to read the events of a Claude Managed Agents session. The first opens a live stream that the client consumes with `for await`. The second fetches events on request, for polling. Each takes the session ID.

```typescript
// Live stream
const stream = await client.beta.sessions.events.stream(session.id);
for await (const event of stream) {
  console.log(event.type);
}

// Polling
const events = await client.beta.sessions.events.list(session.id);
```

A stream can fail, or end without an error before the turn is over, so a streaming client reconnects until it reads the status that ends the turn.